**I assumed I could just switch on the HTTP status when the analytics usage call fails. Where does the specific error name live?**

The status alone is too coarse. For the Claude API's beta Get Token Usage By Dimension endpoint (`GET /v1/organizations/analytics/usage`), the specific code is nested in the JSON response body at `error.details.error_code`: open `error`, then `details`, then read `error_code`.

The code specific to this endpoint is `cmek_key_disabled`, which arrives with HTTP status 400. Since a 400 is also what an organization with HIPAA readiness enabled receives from this endpoint, a handler that needs to detect the disabled-key case should compare `error.details.error_code` with `cmek_key_disabled`. General HTTP errors remain possible as well, so keep a fallback branch.